Because students don't remember briefs that someone else wrote, `/law-student:case-brief` by default hands the law student a template with questions instead of a finished brief, whichever mode it runs in. Once the student has written each part, Claude's job is to review it, challenge it and point out gaps. Anthropic's claude-for-legal law-student plugin names this the "don't brief it for me" rule and labels it a hard rule of the skill.